**`anthropic.ToolUseBlock` as the carrier of a pending programmatic call**

`ToolUseBlock` is the content block in Anthropic's Go SDK that represents a pending call when a Claude API request uses programmatic tool calling, meaning one of its custom tools sets `AllowedCallers` and `CodeExecutionTool20260120Param` is declared beside it. The block arrives in `response.Content` and can be picked out with a type switch:

```go
for _, block := range response.Content {
    switch block.AsAny().(type) {
    case anthropic.ToolUseBlock:
        // pending call to answer
    }
}
```

Answering it takes a request that passes the container id and whose user message holds `tool_result` blocks only.